"Which of our teams have their own Claude Code rules, and whose rank highest?" Mei-Lin, newly responsible for developer tooling at a university research computing center, inherited a setup that nobody documented.

One request to the beta Claude Code Managed Settings API answers both halves of her question:

```
GET /v1/organizations/claude_code/managed_settings/rbac_groups
```

This endpoint lists the organization's RBAC Groups, the groups that members belong to, that have Claude Code managed settings. Groups without managed settings are not what it reports. The list is sorted with the highest precedence first, so the group at the top of the response is the one with the greatest precedence, and Mei-Lin can read the ranking straight from the order of the results without sorting anything herself.